**Triage role (Claude Security)**

Triage is a role that can be given to a member of a Claude Security Project through the Project's Share button. It allows three things: viewing findings, updating their status, and starting fixes. A finding is a vulnerability that Claude has reported in the Project's repositories. The other two roles are Full, which covers managing findings, settings, and access, and View. Claude Security is part of Claude.ai and is offered in beta to Claude Enterprise accounts.